**Interpreting a 403 on a Claude Tag channel update**

A 403 status in reply to a request that changes a Slack channel's Claude Tag settings can carry one of four endpoint-specific codes. Read `error.details.error_code` in the body to see whether it is `organization_level_scoped_api_key_required`, `compliance_configuration_restricted`, `claude_tag_writes_not_enabled` or `api_key_scope_missing`. These are the 403 codes listed for the Claude API's beta Update Slack Channel endpoint, which may return general HTTP errors as well.